**I'm new to batches and just canceled one on the Claude API. I assumed everything in it halts the instant I cancel, so nothing more gets processed. Is that how it works?**

Not quite. After you initiate cancellation with `POST /v1/messages/batches/{message_batch_id}/cancel`, the Message Batch (your group of Message creation requests) enters a state named `canceling`. While the batch is in that state, the system may complete any requests that are already in progress and cannot be interrupted. Cancellation is finalized after that.

So some requests can still finish after you ask to cancel. Treat `canceling` as an intermediate step between your request and the finalized cancellation, and don't write code that assumes all work stopped the moment the call was made.